# Code review: MCP Registry listing for the `widget-mcp` crate

The pull request adds a `server.json` file so that a Rust Model Context Protocol (MCP) server appears in the MCP Registry (currently in preview). The package entry under review:

```json
{
  "registryType": "cargo",
  "identifier": "widget-mcp",
  "version": "0.3.0",
  "transport": {
    "type": "stdio"
  }
}
```

**On the absent `runtimeHint`.** You asked whether this was an oversight. It is fine, and the documented Cargo example leaves it out on purpose. npm has `npx`, PyPI has `uvx`, and NuGet has `dnx` (.NET 10 SDK Preview 6+) as per-invocation runners. Cargo has no counterpart to them.

**On the install instructions.** The draft tells users to reinstall for each session, which is wrong. Installation is one-time: `cargo install widget-mcp` puts the compiled binary in `~/.cargo/bin`, on PATH, and MCP clients afterwards call it directly by name.

**On prerequisites.** Please state that users need the Rust toolchain (`rustup`). A `cargo` listing distributes source through crates.io, so `cargo install` cannot be run without it. Source distribution suits this project, as it is idiomatic Rust and matches the usual way of publishing Rust CLIs, but the requirement should be written down.

**On the README.** The ownership token is missing. Add it as a plain, visible bullet in the Links section, which is the recommended pattern for Cargo packages:

```markdown
- MCP Registry name: `mcp-name: io.github.username/widget-mcp`
```

The name in the bullet must match the server name in `server.json`. Approved once these three changes are in.